Priya maintains a small dashboard that lists every time an administrator let a Claude plugin version through despite its security scan's verdict. One row puzzles her because it holds two different scan identifiers, and she suspects a parsing bug.

Her parser is fine. The Compliance API activity feed (`GET /v1/compliance/activities`) records these decisions as `claude_plugin_security_scan_override_updated` activities, and they can carry two IDs. The top-level `scan_id` names the scan whose verdict the decision applies to. The optional `scan` object is a snapshot of the scan in effect for the version at that moment, and it has its own `scan_id`. The two differ when a newer completed scan had replaced the allowed one, or when the allowed scan was no longer on record.

Priya stores them in separate columns. She also handles a null `scan`, which means the version had no scan or its result could not be read.